`BetaContainerSkill` is the beta Messages type for a Skill reference in a request's `container`, in Claude SDK releases that no longer send `skills-2025-10-02` (Python SDK 1.2.0 and later, for example). It was formerly called `BetaSkill` and keeps the same fields: `type`, `skill_id`, and `version`. `BetaSkill` now denotes the Skill resource. The pair lines up with `ContainerSkill` and `Skill` in the non-beta types.